**Q: How do I retire an option in the Anthropic TypeScript SDK? And do changes that affect only the types matter?**

CLAUDE.md, the contributor guide in the anthropics/anthropic-sdk-typescript repository, says that deprecating a name or an option means marking it `@deprecated` in its doc comment. A deprecated option also logs a deprecation message when it's passed.

Type-level changes do matter. A change that only the TypeScript compiler, `tsc`, notices doesn't break a running program, but it can fail a user's build. The guide says to avoid such a change where you can and to call it out in the PR where you can't.